**When a bug lands in the wrong Slack channel**

A report posted in a general Slack channel belongs with the team that owns the affected code. Claude Tag can carry the thread to that team's channel together with the request to fix the bug. This works only if the original and the destination channels are both public, and if the destination includes both you and Claude. The command that does it is `!fork`, followed by the target channel and the fix prompt:

```text
@Claude !fork #data-platform in acme/data-pipeline, reproduce the bug described in the linked thread, fix it, and open a draft PR. Done means CI is green and the PR links back here.
```